**How do I tell if my firewall is blocking Claude from my MCP server?**

Look at your edge logs. For a Claude MCP connector, the signs to search for when ruling out a web application firewall (WAF) are `403` and `429` responses. If they show up and the WAF is the cause, allowlist the egress IP range that Anthropic publishes, which is listed in Anthropic's IP address reference. That range matters because claude.ai connectors run on Anthropic's infrastructure and send requests to your server over the public internet.

In the connector diagnostic checklist, this WAF check comes fourth, after public DNS resolution, public reachability and the redirect check, and before the OAuth discovery metadata.